Hook JSON output is how a Claude Code hook, a user-defined command run at a point in Claude Code's lifecycle, can return a decision. It can fail silently: the JSON is valid, the decision has no effect, and the transcript reports no error. Two causes are worth checking. Something else may write to stdout before the JSON, usually an unconditional `echo` in the shell profile, so the output no longer begins with `{`. Alternatively, a field may sit at the wrong level, such as `permissionDecision` at the top level instead of inside `hookSpecificOutput`.